**Q: I've run in-house litigation for years, and my reading is that `/subpoena-triage` in the claude-for-legal litigation-legal plugin will point out that we could ask the court to throw out a subpoena but leaves the motion to us. Correct?**

That reading is correct. The skill does not move to quash a subpoena; it only surfaces the option. Its triage file has a field for the motion-to-quash window, and the recommendation at the end addresses whether to move to quash. The motion itself falls outside the skill, and the stated reason is that "the motion is legal work that requires jurisdiction-specific analysis."